`runner.feed_messages` accepts its messages as a splat, not as an array. In the Claude Ruby SDK's tool runner (beta), it injects follow-up messages before the loop continues:

```ruby
runner.feed_messages({role: "user", content: "Also check Boston."})
```

Called between `next_message` calls, it doesn't take over message history. Called from inside an `each_message` or `each_streaming` block, it does.